Suppose a developer wants Claude to use GitHub functionality but does not want to write any integration code for it. Tools such as `get_repos` can live outside the developer's server, with the schema and the function that calls GitHub already implemented by someone else. The developer's server only has to connect to the place that holds them, which under the Model Context Protocol (MCP) is a GitHub MCP Server.